**Attaching workspaces to a telemetry destination in Rust**

To add a workspace to a telemetry destination, send `POST /v1/organizations/telemetry_destinations/{destination_id}/workspaces/{workspace_id}` and receive `TelemetryDestinationWorkspace`. A `DELETE` on the identical path takes the workspace off again and gives `DeletedTelemetryDestinationWorkspace`. The destination's workspaces are read with `GET /v1/organizations/telemetry_destinations/{destination_id}/workspaces` as `Page<TelemetryDestinationWorkspace>`. Anthropic's Rust SDK calls these `add(WorkspaceAddParams)`, `remove(WorkspaceRemoveParams)` and `list(WorkspaceListParams)`, available on `client.organization().telemetry_destinations().workspaces()`.

```rust
// params: WorkspaceAddParams
client.organization().telemetry_destinations().workspaces().add(params).await
```